**Finding out when a project thread needs you**

How you learn that a Claude Code project wants attention depends on where you use it. In a browser, the signal to check is the dot on the side panel button at the top right of the project. The Claude desktop app, by default, raises a notification when a thread (a session handling one task) needs your input or runs into an error, and when Claude posts in the project conversation. These desktop app notifications stay silent while the project is the thing you're viewing. Projects is a public beta feature for Pro, Max, Ultra, Team, and Enterprise plans.